**Compliance Access Key types and `organization_id` in the Plugins API**

A Compliance Access Key, the credential for Claude Enterprise's Compliance API, reaches different data in the Admin API's Plugins API depending on how it is tied to an organization. When the key is restricted to one organization, it reads that organization and no other. When the key has no organization of its own, every request must include the `organization_id` query parameter, set to a linked organization's UUID or `org_`-prefixed ID.